The Federation section of the Claude API's beta organization reference documents 13 endpoints, sorted into three groups. Federation issuers have five operations: create, list, get, update and archive. Federation rules have the same five operations. Federation rule workspaces, meaning the workspaces attached to a given rule, have three: add, list and remove. The issuer endpoints sit under `/v1/organizations/federation_issuers`, while the rule endpoints and the rule workspace endpoints both sit under `/v1/organizations/federation_rules`.